Lucía owns her design agency's workspace and is connecting an internal endpoint to Claude Tag. She opens the admin screen hoping to copy a list of her assistants' identifiers into the gateway's config file, and cannot find one.

The console does not list agent IDs, the `cagt_` identifiers. What the **Connect a gateway** dialog in Claude Tag admin settings does show is two values. The first is her organization's **Subject prefix**, the start shared by the token subjects of all her agents:

```
wimse://identity.anthropic.com/org/<YOUR_ORG_ID>/agent/
```

Her organization ID is the `org_` segment in it. The second is the **Control subject**, the subject that the connection check uses.

For the agent IDs themselves, the Claude Tag gateway sample (anthropics/claude-tag-wif-gateway-sample) offers its authorization log, which shows an agent's full subject after its first call. Lucía copies a subject from there only if it starts with her Subject prefix.